# Questions users ask about new Claude Desktop features in third-party deployments

These answers describe what Claude Desktop v20.24353.0 (2027-01-05) added for people whose organization runs a third-party (3P) deployment.

**Can Claude look at another app's window?**
On Windows, yes. The release added other apps' windows to the @ menu in the Claude tab. When you pick one, Claude receives a picture of that window. If the option is missing, your administrator may have set `quickEntryScreenshotsEnabled` to `false`, which turns it off.

**How do I get a written report with sources?**
Open the + menu in the Claude tab and choose Research. It was added for cases where web search or a remote connector is available. Producing one report can involve dozens of model requests, and all of them count toward your organization's token limit.

**Can I review Claude's approach before it begins?**
Plan mode does that, and this version brought it to both chats and tasks. Ask Claude to plan first. It starts the work after you approve the plan.

**Can Claude pass a message from one of my projects to another?**
It can when three conditions are met. An administrator has to turn on `projectMessagingEnabled`, a setting introduced in this version that is off by default. The setting `projectCoordinatorEnabled` must be on as well. You also have to allow it. The messages travel between your own projects.

**Which of these needs the new setting switched on first?**
Project messaging does, because its setting starts out off. The window picker works the other way round: the administrator's setting is what disables it.